A furniture maker had a finished promotional clip that came out of an AI video generator at 720p, and the trade-show screen it was headed for called for something sharper. She wanted to know whether the tool she was already using had a step for raising resolution.

The QuickDesign skill in the claude-plugins-community repository lists a model for this job, `topaz-video-upscale`. It is a Topaz video upscaler filed under the category `video_upscale`, served through the provider fal, with the status post-pipeline, which means it runs after the video has been generated and assembled. It takes 720p or 1080p generation output up to 1080p or 4K. Pricing is per second of video, and an optional multiplier applies when the output is requested at 60 frames per second.